Three services at a solar-panel installer call the Claude Messages API, and each should retry refused requests on another model without paying to cache the conversation twice. The discount is called fallback credit, and the way to get it depends on the service.

The quoting tool runs its own checks before deciding whether to retry. Because that logic is custom, it redeems the token itself: it sends the `fallback-credit-2026-07-01` beta on both requests and copies `fallback_credit_token` from the refusal's `stop_details` into the retry.

The FAQ bot only needs a second attempt. Server-side fallback or client-side fallback suits it, since either applies the credit automatically.

The site-survey writer uses Resumable Messages. Its resumption token gives the same credit, so it retries on another model with that. A request that turns on `resumption` can't send `fallback_credit_token`.